# Memo to a new admin: reading the Linked accounts page

Welcome to the team. Part of your job is watching our AWS, Google Cloud and Azure accounts in Anthropic's Verification Portal for Claude Platform. When an account shows anything other than Linked, open it from the **Linked accounts** page and act on its status.

Two statuses mean that the link doesn't exist yet, and both need a click from you. **Waiting for verification** pairs with the **Continue verification** button. **Verification failed** pairs with **Retry verification**. During this stage the attempt is saved only in the browser where it was started, so a colleague's unfinished work looks to you like an account that isn't linked.

The other two statuses describe an account that is already linked. What remains is Anthropic's sharing of our existing user profiles with it. **In progress** says that the sharing is still running, and you wait. **Taking longer than expected** says that it has stalled. If that status doesn't clear, contact our account team or Anthropic support.

You may also refresh a linked account one day and get “Couldn’t verify access”. The link holds in the meantime, and your task is to grant the access again:

1. Click **Link account** on the **Linked accounts** page.
2. Enter the same account, using the project ID if it is a Google Cloud project.
3. Run the setup that the portal shows.
4. Click **I’ve granted access**.
5. Click **Verify**.